**The build label seems to be missing**

A food-truck collective's developer resent a failed first publish of a prep-list plugin and received `409 plugin_name_taken`. She fetched the plugin, hoping to match the label that her run attached, but isn't sure where to compare it.

In Claude Platform's Plugins API, the `release_notes` to compare belong to a version. To judge a whole plugin, follow its `latest_version_id`:

1. Get the plugin named in `details.plugin_id`.
2. Read the version that its `latest_version_id` names.
3. Compare that version's `release_notes` with the value uploaded.

This comparison is needed when several runs share a key or the key's `api_key_id` is unknown, and it is made in addition to checking `created_by`. A `null` value means the plugin is treated as not hers. Before adopting it, she also confirms that `created_at` is not earlier than her first attempt.